**If we switch on the Compliance API today, will Anthropic fill in last year's events in the Activity Feed?**

It won't. The Activity Feed, which lists your organization's activity at `GET /v1/compliance/activities`, starts recording when the Compliance API is first enabled for the organization, and nothing earlier is backfilled. Activities that do get recorded are retained for 6 years.

One category behaves differently. For an organization enrolled in Access Transparency, those events are recorded even while the Compliance API is off. Your feed can therefore hold some Access Transparency events that are older than the day you first enabled the API, while other activity, such as chats and file uploads, starts at enablement.